Eight minutes into a long refactor, Ingrid is still staring at the screen. She has tried setting a kitchen timer so she can step away from Claude Code, but her guesses are either too early or too late.

Hooks solve this. In Claude Code, hooks are shell commands that fire on Claude Code events. A `Stop` hook that sends a desktop notification pings her the moment a long task is done, so she can kick off the refactor and walk away for coffee. She does not need to write the script herself. She asks Claude:

```
add a Stop hook that sends a desktop notification when you finish
```

Claude writes the script and wires it up, and the notification takes over from the timer.